**Screen failure (clinical-trial-protocol skill, Section 5.4)**

A screen failure, as defined in the clinical-trial-protocol skill in Anthropic's anthropics/healthcare repository, is a participant who consents but does not meet eligibility. Section 5.4 of the generated protocol, targeted at 20 lines, states that each screen failure is documented along with its reason and that screen failures are reported to the institutional review board (IRB) and in study records. It also specifies whether re-screening is allowed and under what circumstances.